Elif, a data engineer, went through the installer in her terminal, closed the browser tab that appeared at the end, and typed `@claude` in an issue. No reply came.

She stopped one step early. In `/install-github-app`, the quick setup for the Claude Code GitHub Action, Claude Code lists the planned repository changes and the user confirms with **Yes, make these changes**. Claude Code then pushes a branch containing the workflow files, already set to use the saved secret, and opens GitHub with a pull request ready to create. It leaves the creating and merging to the user, and the workflows turn on only after both are done. Elif needs to create the pull request from the pushed branch and merge it. After that she can test mentions by tagging `@claude` in an issue comment.